# How Claude apps gateway learns what sits in front of it

Claude apps gateway accepts HTTPS connections from Claude Code clients, signs users in through OpenID Connect (OIDC), and forwards model requests upstream. In the Google Cloud example, a working illustration and not a supported production deployment, two blocks of `gateway.yaml` describe its network position. These values assume an internal Application Load Balancer in front of Cloud Run:

```yaml
listen:
  host: 0.0.0.0
  port: 8080
  public_url: https://claude-gateway.internal.example.com
  trusted_proxies: [169.254.0.0/16, <your-proxy-only-subnet-cidr>, <your-load-balancer-ip>]
upstreams:
  - provider: vertex
    region: <your-region>   # one that offers your models, or global
    project_id: <your-project>
    auth: {}
```

The `vertex` upstream is Google Cloud's Agent Platform. An empty `auth: {}` tells the gateway to use Application Default Credentials from the runtime service account.

`public_url` holds the load balancer's hostname. You provision that load balancer yourself, with an internal DNS name and a certificate. Cloud Run's `internal` ingress setting already lets internal Application Load Balancers through. The wider `internal-and-cloud-load-balancing` setting adds only external ones, and the gateway's `/login` private-network check rejects their public addresses.

The gateway derives its public origin from `public_url` alone and disregards `X-Forwarded-Host` and `X-Forwarded-Proto`. A changed value therefore requires a redeploy, and the OAuth client's authorized redirect URI must read `<public_url>/oauth/callback` before anyone signs in for the first time.

`X-Forwarded-For` is treated differently: the gateway uses it for client IPs, but only when `listen.trusted_proxies` is set. The three entries above suit the load balancer topology. Cloud Run reached directly, without a load balancer, needs only `169.254.0.0/16`. A GKE internal Ingress of class `gce-internal` needs the proxy-only subnet's CIDR and the Ingress's IP address.